Specificity separates actionable eval audit findings from ones that cannot be acted on. In an audit of an eval for Claude models or prompts, "Case 14's expected answer looks stale - the library changed its default in v3" is actionable: it identifies the case (14) and the cause (a changed default in v3). "Some labels may be stale" raises the same worry but identifies neither a case nor a cause, so it is not actionable.